**How much should I trust a single eval run that barely clears my threshold?**

Very little. In a measured Claude cost migration on a frontier-hard eval, one model and effort configuration scored 11 of 20 on the selection pass, which put it one point over the quality floor. The identical configuration then drew 11, 6 and 11 across three fresh confirm runs. Nothing about the configuration changed between those runs, yet one of them landed five points lower. A one-point margin at one repeat can therefore be a 6 the next time. When a Claude configuration's margin over your floor is within run-to-run noise, repeat the run before building on the result.